**Inspecting the MCP Tunnels chart before install**

*We vet third-party manifests before anything touches the cluster. The MCP Tunnels chart wants an API token just to render. Do I really have to hand it the real one?*

A placeholder is enough. The Helm chart for MCP Tunnels (private beta), which connects Claude to private MCP servers, requires `api.token` to render, but `helm template` does not call the API.

```shell
helm template mcp-tunnel \
oci://us-docker.pkg.dev/anthropic-public-registry/charts/mcp-tunnel \
--version 0.1.0 \
-n mcp-tunnel \
-f values.yaml \
--set api.token=placeholder > rendered.yaml
```

Here `values.yaml` is the chart's values file with your routes added. The resulting `rendered.yaml` contains the Kubernetes resources, which you can review under your organization's vetting practices before installing.